**Enterprise controls in the Claude ecosystem for financial services**

The Claude ecosystem for financial services, which covers connectors, plugins, partner MCP apps and pre-built agent roles, runs entirely on enterprise controls, according to Anthropic. The company describes these as the controls that regulated firms require. Its list includes SSO (single sign-on), SCIM (System for Cross-domain Identity Management), audit logs, custom data retention, and ISO/IEC 42001:2023 certification.